More than 30 specialized skills, ranging from Airflow deployment and data lineage tracing to dbt integration, data analysis and the development of Airflow DAGs (pipeline definitions), come bundled in one entry of the Claude plugin marketplace. That entry is the Data Engineering plugin, found at claude.com/marketplace/plugins/data-engineering.